**Is HTTP the only way to get Safety Cases?**

*A teammate mentioned files in a bucket. Would they match the schema we built for the API?*

Largely. Besides the Safety Cases API (beta, part of the Compliance API), Anthropic can write Safety Cases into a bucket in your own cloud account. These Safety Case files give you a second route for reading and responding to cases, and they reuse the API's field names. The field sets differ, though. `type` and `organization_id` appear only in the API. `schema_version`, `transcripts[].object_key`, and `derived_data_object_keys` appear only in the file. A parser shared between the two shouldn't require any of those five fields in both formats.